Claude Code is an agentic coding tool from Anthropic that lives in the terminal. It understands the codebase it is working in and helps developers code faster in three main ways: it executes routine tasks, it explains complex code, and it handles git workflows. A developer directs all of this work through natural language commands. The tool's public GitHub repository is anthropics/claude-code, whose README gives this description.